Wei is reviewing a pull request for an internal tool at a retail chain. The tool looks up employees' asks for larger spending caps, and a comment in the code asks whether a version header has to be sent and what value it should have.

For Get Spend Limit Increase Request, the beta organization endpoint of the Claude API that retrieves one spend limit increase request, `anthropic-version` is an optional header whose value is a string. The documented example does send it, with the value `2026-10-21`:

```bash
curl https://api.anthropic.com/v1/organizations/spend_limit_increase_requests/$SPEND_LIMIT_INCREASE_REQUEST_ID \
    -H 'anthropic-version: 2026-10-21' \
    -H "Authorization: Bearer $ANTHROPIC_API_KEY"
```

Wei answers the comment in two parts: this endpoint lists the header as optional, and `anthropic-version: 2026-10-21` is the line to copy when the tool includes it.